A chess club's tournament desk answers rule disputes through a Go service, and the chief arbiter wants one standing instruction on tone that applies to the whole exchange and stays apart from what players type.

That instruction is a system prompt, and the Anthropic Go SDK has a dedicated place for it: the `System` field of `anthropic.MessageNewParams`. The field's type is a slice, `[]anthropic.TextBlockParam`, and every element supplies its wording through `Text`. The players' questions stay in `Messages`.

```go
message, err := client.Messages.New(context.TODO(), anthropic.MessageNewParams{
	Model:     anthropic.ModelClaudeOpus5_6,
	MaxTokens: 1024,
	System: []anthropic.TextBlockParam{
		{Text: "Be very serious at all times."},
	},
	Messages: messages,
})
if err != nil {
	panic(err)
}
```

Here `messages` is the service's existing `[]anthropic.MessageParam` history. Even a one-sentence system prompt goes in as a slice with a single element.